A bioinformatician who has spent years on mouse data receives his first human brain samples. He needs to flag dying cells and blood contamination and is unsure whether his usual gene name prefixes still apply.

They do not carry over unchanged, because human names are uppercase. The single-cell-rna-qc skill in Anthropic's bio-research plugin includes scverse QC guidelines that list these patterns for human (Homo sapiens):

```
Mitochondrial: MT-*
Ribosomal:     RPL*, RPS*
Hemoglobin:    HB* (but not HBP1)
```

Mitochondrial genes such as MT-ND1 and MT-CO1 start with uppercase MT-. Ribosomal protein genes are all uppercase, RPL for the large subunit and RPS for the small one. Hemoglobin genes start with HB, with HBP1 left out. The hemoglobin percentage matters for his samples, since the guidelines treat it as an indicator of blood contamination in non-blood tissues such as brain.